A travel planner exposes a flight lookup to Claude as a tool. The lookup reuses an older internal library that throws ordinary JavaScript exceptions, such as `new Error("Airport code not found")`. The developer wonders whether every one must be caught and rewritten before the model can read what went wrong.

With the beta tool helpers in the Anthropic TypeScript SDK, the message is not lost. If a tool's `run` function, the code that executes the tool, throws a plain `Error`, its message is converted to a text content block.

```typescript
run: async (input) => {
  throw new Error(`Airport code not found: ${input.code}`);
}
```

The SDK also has a class made for reporting tool failures to the model: `ToolError`, imported from `@anthropic-ai/sdk/resources/beta/messages`, which takes a string or text blocks. The travel developer can throw `ToolError` in new code, while messages from the older library's plain errors still become text blocks.